**Why did Anthropic add more spend tooling to Claude Enterprise in mid-2026? Wasn't there already a dashboard?**

Anthropic announced richer admin analytics, model-level entitlements and spend alerts for Claude Enterprise on July 2, 2026. A usage analytics dashboard did exist before that date, and the announcement extended it. The reason Anthropic gave was a change in how Claude gets used: as it takes on increasingly difficult and complex agentic work across an organization, usage and cost patterns look different from those of a standard chat tool. According to Anthropic, the additions give admins visibility into how Claude is being used, along with tools to manage what it costs.